A school librarian named Ruth is asked more and more questions about AI by teachers, and she notices that everyone uses the word differently. She has a folder of bookmarked articles but no sensible first step. What she wants is an orderly beginning before any specialised topic.

Her starting point can be the Claude Academy course "AI Capabilities and Limitations", which opens with a section called "Getting started". That section contains three lessons, in this order:

1. "Intro to AI Capabilities and Limitations"
2. "What We Mean by AI"
3. "How AI Gets Its Character"

The title of the second lesson matches her question about the word itself. Ruth can open the course on Claude Academy and take these three lessons first. They are the first of the course's 13 lessons, and the section on Next Token Prediction comes directly after them.